Gate 1 is the first approval gate of the `supplier-escape-to-alternate-source` chain in Anthropic's Claude for Manufacturing plugin. It follows step 2, the root cause step, and requires that the supplier-caused determination have a named human owner before it acts. The skill's reason is that the determination is a commercially significant claim: it says a named vendor caused a defect, and it starts a search for an alternate source.